Priya maintains a small web shop and has just borrowed a laptop with none of her development tools on it. A customer reports a typo-level bug in the checkout page, and she doesn't want to spend an hour installing things to fix it.

A Claude Code cloud session covers this. It runs Claude Code on cloud infrastructure, managed by Anthropic by default, so the borrowed laptop needs no local setup. Priya opens claude.ai/code in the browser, connects GitHub if she hasn't before, selects the shop's repository and describes the bug. Claude clones that repository into an isolated virtual machine, makes the changes there, and pushes a branch. Priya then reviews the branch. Cloud sessions are available on Pro, Max, Ultra, and Team plans, and to Enterprise users whose seat includes Claude Code.